**Making the `claude` command permanently available on macOS and Linux**

A one-time, permanent edit puts Claude Code's install folder, `~/.local/bin`, on your PATH. For Bash on Linux:

```bash
printf '\nexport PATH="$HOME/.local/bin:$PATH"\n' >> ~/.bashrc
source ~/.bashrc
claude --version
```

Silence from the first command means it worked, the second loads the change (reopening the terminal also does), and the third confirms the result. Shells like fish and Nushell need their own configuration syntax followed by a terminal restart. On macOS, where Zsh is the default, write the line to Zsh's file:

```bash
printf '\nexport PATH="$HOME/.local/bin:$PATH"\n' >> ~/.zshrc
source ~/.zshrc
```